A webinar host wants two clean-up buttons in her team's internal tool: one that removes a single unwanted file from a recorded Zoom session and one that removes the session's recordings altogether. Her developer assumes one delete permission covers both, but the two Cloud Recording endpoints are listed with different granular OAuth scopes, the permission names assigned per endpoint.

According to the granular scopes reference in the partner-built Zoom plugin (Anthropic's knowledge-work-plugins repository):

```
cloud_recording:delete:recording_file
cloud_recording:delete:meeting_recording
```

The first belongs to "Delete a recording file for a meeting or webinar", and the second to "Delete meeting or webinar recordings". Each also has `:admin` and `:master` variants, for example `cloud_recording:delete:recording_file:admin` and `cloud_recording:delete:meeting_recording:master`. A tool with both buttons calls both endpoints, so the developer notes a scope for each.